# Change request to the server administrator: dependency-review agent

**System:** our self-hosted Claude Managed Agents server, with workers (the processes that run agent tools) that our team operates.

**Purpose:** an agent that works in a Git repository, looks up library announcements on the web, files findings through an MCP server, and remembers earlier reviews.

**Requested from the administrator**

1. Allow our Git host in the server's settings, so the agent can work in the repository.
2. Add our issue tracker's MCP server host to the allowlist for MCP servers. We authenticate to it with OAuth credentials, so the token endpoint's host must be added too.
3. Add `api.githubcopilot.com` to the same allowlist. We are starting from the example agent in the hosted Accessing GitHub guide, which needs it.
4. Turn on web tools. Agents can't search or fetch until that is done.

**Questions for the administrator**

- Which inference provider does the server use? The provider decides which web tools exist, and some agent definition fields depend on it.
- Do the current settings limit or turn off dynamic workflows? We may hand work to other agents through multiagent orchestration later.

**Handled by our team**

- We will give our workers a writable `/mnt/memory` directory, which agent memory across sessions requires on workers that we run ourselves.
- The prebuilt skills in the hosted Skills guide's examples aren't available here, so we will upload a custom skill with its files in one top-level folder, in the layout `my-skill/SKILL.md`.
- Rubric grading is out of scope. Outcomes are unavailable on a self-hosted server, where `user.define_outcome` gets a `400` error, so the task goes in a `user.message` event.